**How an MCP client learns which tools to give a model**

To let a model use a server's tools, a Model Context Protocol (MCP) client first asks the server which ones are available. It passes those tools to the model, and when the model calls one, the client runs it with `tools/call`. Listings can be dynamic because the client asks for them in this way. The discovery call for tools is `tools/list`, one of the `*/list` methods that cover each server primitive type: tools, resources and prompts.